# Office hours transcript: the advisor tool and Claude Fable 5.2

**Developer:** My Messages API requests use the advisor tool. I switched the executor to `claude-fable-5-2`, left Claude Mythos 5.1 as advisor, and got a 400 `invalid_request_error`.

**Instructor:** The advisor tool, still in beta, requires an advisor at least as capable as the executor. For a Claude Fable 5.2 or Claude Mythos 5.2 executor, only those same two models qualify. Claude Fable 5.1 and Claude Mythos 5.1 are rejected like any other choice.

**Developer:** So I change `model` in the advisor tool definition to `claude-fable-5-2` or `claude-mythos-5-2` and redeploy?

**Instructor:** Yes, but apply it to new conversations. That field lives inside `tools`, and Claude Fable 5.2 runs a prefix check that catches mid-conversation edits to `tools`. If a request sends earlier thinking blocks back after the change, the check fails with a 400 error, unless `prefix_mismatch_behavior` is set to `"drop_block"`.

**Developer:** Another service of mine can't change executors yet. Can it still get the newer advisor?

**Instructor:** It can. Keep the executor and set the advisor's `model` to `claude-fable-5-2`, since every executor model accepts it. Does that service read the advice text?

**Developer:** It logs it.

**Instructor:** Then plan for a change there, because advice from a Claude Fable 5.2 advisor arrives encrypted.

**Developer:** We also run an agent on Claude Managed Agents that has an advisor.

**Instructor:** The same model requirements cover it. When you move that agent's model to Claude Fable 5.2, update its advisor's `model` to `claude-fable-5-2` or `claude-mythos-5-2` too.